SEP-1303, SEP-2164, SEP-1699, SEP-2243 and SEP-414 are Specification Enhancement Proposals (SEPs) on errors, transport and tracing in the Model Context Protocol (MCP). Each is Standards Track and Final.

- SEP-1303 "Input Validation Errors as Tool Execution Errors", created 2025-08-05
- SEP-2164 "Standardize Resource Not Found Error Code", created 2026-01-28
- SEP-1699 "Support SSE polling via server-side disconnect", created 2025-10-22
- SEP-2243 "HTTP Header Standardization for Streamable HTTP Transport", created 2026-02-04
- SEP-414 "Document OpenTelemetry Trace Context Propagation Conventions", created 2025-04-25